Two conditions must both hold before a widget from one of a Code session's own MCP servers can load from a public website in Claude Desktop on third-party (3P). The widget, an MCP App, has to name the site, and the administrator has to list it. Claude Desktop performs this check itself, and the list that it checks is the egress allowlist `allowedEgressHosts`.